# Troubleshooting: Duplicate or Missing Items in a Cached MCP List

**Applies to:** Model Context Protocol (MCP) clients that cache paginated list results, such as `tools/list`, under specification revision 2026-07-28.

**Symptom 1: an item shows up twice, or an item is missing, after the pages are joined.**

This does not indicate a protocol violation. MCP makes no promise of consistency across pages. When the server's data changes between the fetch of one page and the fetch of another, the client may see duplicates or gaps.

Routine cache maintenance can produce the same effect. When a cached page passes its `ttlMs` (the freshness period in milliseconds), the client SHOULD fetch that page again with its cursor, the parameter that identifies a page of the list. The refreshed page then sits beside pages fetched earlier, and the data may have changed in between.

*Fix:* if the client needs a consistent snapshot of the whole list, it SHOULD request the list again from the beginning by sending no cursor.

**Symptom 2: the server returns an error for a cursor that worked before.**

The cursor has become invalid. Dropping only the affected page is not the recommended response.

*Fix:* the client SHOULD throw away every cached page of that list and re-fetch from the beginning.

**Telling the cases apart:** an expired page with a working cursor calls for refreshing one page. A need for a consistent full list calls for a restart without a cursor. A rejected cursor calls for discarding all cached pages and then restarting.